**Eleven tools for cloud procurement in Claude**

Eleven tools appear on one Claude marketplace listing for discovering, evaluating and procuring cloud solutions. Grouped by the verb that starts each name, six begin with get: `get_aws_marketplace_uploaded_files`, `get_aws_marketplace_recommendations_report`, `get_aws_marketplace_comparisons_report`, `get_aws_marketplace_evaluation_report`, `get_aws_marketplace_solution` and `get_aws_marketplace_related_solutions`. Two begin with delete: `delete_aws_marketplace_uploaded_file` and `delete_aws_marketplace_conversation`. The remaining three are `ask_aws_marketplace`, `generate_aws_marketplace_file_upload_url` and `search_aws_marketplace_solutions`. Together they form the tool set of the AWS Marketplace plugin for Claude.